**Seeing which versions a skill has**

A developer who wants to know what versions exist for a particular skill in the Claude API sends a GET request to that skill's `versions` path. Each request covers a single skill, and the answer is split into pages, so a long history can take several calls to read. The full route is `GET /v1/skills/{skill_id}/versions`, and the beta API reference calls this operation List Skill Versions.